**Moving date arithmetic out of Claude and into a tool**

Finding the date 379 days after January 13th, 1973 calls for accurate date arithmetic, and Claude does not always add time periods well by itself, particularly over many days. A dependable approach is to let a developer-built custom tool perform the addition instead. In the reminder project of the Claude Academy course "Claude with Google Cloud's Vertex AI", the tool with that role is named "add duration to date time".